**A bucket ends up tied to one Anthropic organization**

If you work in several Anthropic organizations, a slip is lasting: a Google Cloud Storage bucket used by one of them becomes unavailable to all others for customer-owned storage, and its record can no longer be deleted. The lock comes with the first successful Admin API attach, or with saving or creating a workspace in the Claude Console with that bucket selected. So check the active organization, or the owner of your key or token, first. The record is called External Storage in the API and a storage destination in the Console, under Enterprise Frontier Safeguards (beta).